The docker-memory demo in Anthropic's claude-quickstarts repository uses three credentials, each with its own blast radius. The org credential (`ant auth login` or `ANTHROPIC_API_KEY`) runs `ant apply` and creates sessions, and it never reaches the sandbox host. The environment key lives only in the `start.sh` poller and can only claim work. Each container holds just its session's token, so an agent that reads its own environment cannot claim other sessions' work or read their memories. The memory endpoints reject the environment key outright.